An approval queue at a municipal transit contractor holds each change for two days. The tool captures Claude's Slack add-on list when the request is filed and submits the edited copy once a manager signs off.

That gap is risky for a Claude Tag Bundle, which gives Claude tools in Slack and loads plugins into its sessions. An update through the Claude Tag API removes every plugin missing from the request. If someone adds a plugin in claude.ai during those two days, the stored copy lacks it and the update drops it.

The tool should store only the intended change, such as one ID to add. At approval time it reads the Bundle's plugins again, applies that change and sends the full list. It should also guard against an accidentally empty list, which removes all of the Bundle's plugins. The API is in beta, for Claude Enterprise organizations only.